**Q: How does Claude Code's auto mode know which of our servers or data stores are sensitive? Can I tell it?**

Yes. Several default block categories of the auto mode classifier, the model that reviews Claude's actions instead of you, depend on environment entries (`autoMode.environment`). Sensitive remote targets and protected infrastructure-as-code (IaC) scopes are two examples, and you can narrow those entries to concrete names.

Sensitive data locations are listed there as well. Once a location appears as one in your environment, the classifier blocks three things by default: accessing the location, copying data out of it, and sending its data to an audience that the entry excludes.